One call from a film studio's production tool came back with an error while readying Claude for a new shoot's Slack channel. The change history nevertheless shows two fresh entries for that channel, and the developer suspects that the history is wrong.

The history is accurate. A Claude Tag API request that sets a channel up records two Activity Feed events: `ccr_agent_created`, for the setup, and `ccr_agent_slack_binding_created`, for tying the channel to its Slack IDs. A request that returns a channel setup error records both as well, because it set the channel up first.

The production tool should therefore read the pair as one setup rather than two, and should expect the pair alongside a channel setup error. Events are recorded while the organization's Compliance API is on. The Claude Tag API is in beta and available only to Claude Enterprise organizations.